**Q: I always figured Anthropic's cost report came back in one response and only the usage report had pages. Does my export script need a loop for both?**

It does. Both endpoints of the legacy Usage and Cost API for Claude Console organizations paginate, `/v1/organizations/cost_report` as well as `/v1/organizations/usage_report/messages`. Check `has_more` on every response. When it is `true`, send the request again with the response's `next_page` value in the `page` query parameter, and stop once `has_more` is `false`. A follow-up usage request looks like this:

```bash
curl "https://api.anthropic.com/v1/organizations/usage_report/messages?\
starting_at=2025-01-01T00:00:00Z&\
ending_at=2025-01-31T00:00:00Z&\
limit=7&\
page=page_xyz..." \
  -H "anthropic-version: 2026-10-21" \
  -H "x-api-key: $ANTHROPIC_ADMIN_KEY"
```

Here `page_xyz...` stands for the `next_page` value that the previous response returned.